GPU support in Claude Science varies with the place the code runs. Anthropic's cloud, the default location, has no GPUs. On your own computer, code can use NVIDIA GPUs and Apple silicon GPUs, and both need extra setup. On a server, lab machine, or cluster, code can use NVIDIA GPUs, and it can use Apple silicon GPUs with extra setup.